**What tools are for in the Claude API**

Tools, defined in the `tools` parameter of a Claude API request, serve two kinds of purpose. The first is workflows that include running client-side tools and functions, where your code executes what the model calls. The second is broader: tools can be used whenever you want the model to produce a particular JSON structure of output. A client tool's `input_schema` is the JSON schema for the `input` that the model writes into its `tool_use` content blocks.